**`"Bash"` in `disabledBuiltinTools`**

`disabledBuiltinTools` with a `"Bash"` entry turns off commands in the advanced file analysis sandbox, the VM where Claude runs code on attachments in Chat in Claude Desktop on third-party (3P), while web fetch keeps working. The entry reaches beyond Chat. Claude also loses the ability to run commands with its shell tool in tasks and Code sessions, and that includes tasks that users start from the home screen.